`not_captured` is one of the `reason` values that the Compliance API returns on a `content_unavailable` message from GET `/v1/compliance/apps/sessions/local/{local_session_id}/messages`, the endpoint that reads a local session's transcript. It means the turn's content was not captured for compliance retrieval. The value is not proof that no record was stored. Content that the storage layer's access policies withhold also reads `not_captured`, or `not_yet_available` while the turn is recent.